While tidying a repository, an engineering lead named Owen renames a folder of agent instructions from `roll-dice` to `dice-roller`, because it reads better to him. He leaves the file inside untouched and then wonders whether anything in it depends on the old folder name.

It does. The folder is an Agent Skill, a folder containing a `SKILL.md` file. That file begins with frontmatter, a block of fields between `---` lines, and the `name` field there is a short identifier for the skill. The `name` must match the name of the skill's folder.

Owen can either restore the old folder name or change the field. If he keeps `.agents/skills/dice-roller/SKILL.md`, under VS Code's default skills directory, the frontmatter becomes:

```markdown
---
name: dice-roller
description: Roll dice using a random number generator. Use when asked to roll a die (d6, d20, etc.), roll dice, or generate a random dice roll.
---
```